Laptops on a tax-form automation team have drifted: one has Helm 4.0.0, another 4.1.0. Either installed the agent stack on a test cluster without complaint, so the team lead sees no reason to standardize.

A clean install is no evidence in this case. For self-hosted Claude Managed Agents on Google Kubernetes Engine (GKE) 1.36.3-gke.1767000 or later, Helm 4.0.0 through 4.1.0 should be avoided. The sandbox chart, `cma-sandboxes`, which runs the dispatcher and the sandbox pods, installs with those versions but can refuse a later upgrade such as this one:

```bash
helm upgrade cma kubernetes/chart --namespace cma -f cma-values.yaml --wait
```

The trouble would surface only when someone tries to change a value, such as the egress settings. Both laptops fall inside the affected range, so the team should move to a Helm version outside it before the production install.